**Our worker starts Monday morning with a generated token for Claude Platform on AWS and is failing by Tuesday. The SDK renews these in the background, right?**

It doesn't. The SDK does not refresh short-term API keys automatically, so renewal is your application's job: when the token expires, generate a new one and construct a new client with it.

A Monday morning token cannot survive until Tuesday. Twelve hours is both the default and the maximum lifetime on Claude Platform on AWS. The cap is the lesser of three values: the duration you requested, the expiry of the AWS credentials that generated the token, and 12 hours. If those credentials expire in two hours, the token lasts at most two hours.